**Comparison: how legal information reaches Claude**

Anthropic's Claude for legal teams page describes three routes by which a team's information gets to Claude. They differ in what comes in and how it arrives.

| Route | What comes in | How it arrives |
|---|---|---|
| Open-matters artifact | A matter list and recent activity | The user brings them |
| Claude for Microsoft 365 | Pleadings, prior versions, and Outlook context | Claude pulls them in |
| Plugins for legal data | Contract systems, document repositories, and matter data | Through the open Model Context Protocol (MCP) |

The open-matters artifact is one of Anthropic's legal artifacts, which are ready-made templates that a team can edit. Once it has the matter list and recent activity, Claude orders the matters by stage and names the next step for each one. Hearings, limitation dates, and offers about to run out are flagged.

Claude for Microsoft 365 gathers its material while the lawyer works in Word. With pleadings, earlier versions, and context from Outlook in hand, Claude drafts the document's next turn for the lawyer to review. Each change is tracked so that it forms part of the audit trail.

Plugins connect Claude to the systems where legal data is kept, using MCP, which Anthropic describes as an open protocol. A team looking for connections to its legal ecosystem can browse plugins for its legal research, document management, and contract tools in one place.